A 28-day expiry, followed 3 days later by deletion of the earlier versions, is one of the retention schedules applied to an Amazon S3 bucket used for customer-owned storage in the Enterprise Frontier Safeguards beta. It comes from a lifecycle rule in the setup file, the CloudFormation or Terraform file supplied by the Claude Console. The files that follow this schedule are Transcripts and Safety Case summaries.